**`issueDelete` and other single-issue mutations in Linear**

`issueDelete(id)` is a soft delete in the Linear GraphQL API: it moves the issue to trash. The linear-api skill's reference in anthropics/claude-tag-plugins lists it beside three pairs of mutations. `issueArchive` and `issueUnarchive` archive and restore an issue, `issueAddLabel` and `issueRemoveLabel` toggle one label, and `issueSubscribe` and `issueUnsubscribe` manage subscriptions.

```graphql
issueDelete(id)
issueArchive(id)             issueUnarchive(id)
issueAddLabel(id, labelId)   issueRemoveLabel(id, labelId)
issueSubscribe(id, userId)   issueUnsubscribe(id, userId)
```